**How do I get Claude's reply incrementally in Rust and still end up with the whole message?**

*I'm new to the Anthropic Rust SDK. I want output while Claude is still writing, but I also need the complete message afterwards. Do I have to stitch the pieces together myself?*

No, the SDK can assemble it. In the Anthropic Rust SDK, which is in beta, `client.messages().create_stream(params)` streams the reply and hands you events as they arrive. Chain `.accumulate()` onto that call, before the `.await`, and the SDK also builds the full message from those events. You then fetch it with `final_message()`:

```rust
let mut stream = client.messages().create_stream(params).accumulate().await?;
while let Some(event) = stream.try_next().await? {
    // handle each event as it arrives
}
let message = stream.final_message().await?;
```

The position matters: `.accumulate()` sits between `create_stream(params)` and `.await`.